**Q: We deploy Claude Desktop on 3P through a managed profile and want those settings in the Enterprise Admin Console. The config window is read-only on our machines, so is exporting off the table?**

You can still export. Claude Desktop's in-app configuration window for third-party (3P) inference opens in read-only mode when a managed profile on the device sets any key other than app-behavior keys. In that mode it shows the deployed values, and its **Export** menu offers **JSON config (redacted)**, a file to import into the Enterprise Admin Console.

Check the app version first, because this option requires Claude Desktop 4.23118.0 or later. If you want to write a new configuration instead, do that from a device without such a profile.